**Briefing: OAuth Scopes for the Zoom Phone Dashboard Endpoints**

The Zoom plugin, a partner-built plugin in the anthropics/knowledge-work-plugins repository, carries a reference table of granular OAuth scopes, the colon-separated strings listed for each Zoom API endpoint. Its Dashboard group for Zoom Phone contains only scopes that begin with `phone:read:`, and each is given in an `:admin` and a `:master` variant. "Get call QoS", for instance, is listed with `phone:read:call_qos:admin` or `phone:read:call_qos:master`.

**Calls.** Two endpoints, "List past call metrics" and "List call logs", share `phone:read:list_call_logs:admin` or `phone:read:list_call_logs:master`. "Get call details from call log" is listed under the singular name, `phone:read:call_log:admin` or `phone:read:call_log:master`.

**Location.** Real-time location for users is listed with `phone:read:realtime_location_users`, and real-time location for IP phones with `phone:read:realtime_location_devices`. Tracked locations come under `phone:read:list_tracked_locations`. Two further endpoints list detectable personal location users, with `phone:read:detectable_personal_location`, and users' permission for location sharing, with `phone:read:location_sharing_permission`. Each of these five names takes the `:admin` or `:master` suffix.

**Emergency.** "List default emergency address users" is paired with `phone:read:default_emergency_address`, and "List nomadic emergency services users" with `phone:read:nomadic_emergency_services`. Both names are completed by `:admin` or `:master`.

In total the reference lists eleven Dashboard endpoints and ten distinct scope names for them, because the call metrics and call logs listings use the same one. No `phone:write:`, `phone:update:` or `phone:delete:` scope appears in the Dashboard group.